# Decision guide: do dynamic workflows fit your Managed Agents project?

In Claude Managed Agents, dynamic workflows is the feature that lets an agent write workflows and start runs. The workflow is the agent-written program that runs many agents and combines their results, and a workflow run is the execution of one such program. Four questions help you decide whether to use it.

**Is the task too large for one conversation?** That is the case the feature serves. If you need hundreds of documents reviewed, the session's agent can write a workflow for the work you describe, and the program runs the other agents and merges what they return.

**Can you build on a beta?** Workflow runs are a beta feature, and they use the beta header `managed-agents-2026-04-01`.

**Is your platform supported?** Three platforms offer workflow runs:

| Platform | Status |
| --- | --- |
| Claude API | beta |
| Claude Platform on AWS | beta |
| Claude Models on Google Cloud (Anthropic managed) | beta |

**How is the data retained?** Workflow runs aren't eligible for zero data retention (ZDR). There is one exception, which is self-hosted Managed Agents under Legacy ZDR. Sessions in Managed Agents are stateful resources, so a session's transcripts persist until you delete them.

A large task that can be split among agents, on one of the three platforms, is a good match when beta status and that retention behavior suit the project.